PDFs and images, which `get_document_content` reports as `binary_not_extracted`, need an extra extraction hop in mcp-server-fhir (anthropics/healthcare). The attachment is first saved to a temporary file that the server picks, with 0600 permissions, and its path goes to the healthcare plugin's `doc-extract` skill, OCR included. Removing the file later is the caller's job. The saving is done by:

```
save_document_for_extraction(doc_ref_id)
```

Lacking `readOnlyHint`, it triggers a prompt. It takes every content type, deriving an extension for unfamiliar ones from magic bytes or the subtype.